**GoodMem plugin: built-in model registry**

GoodMem, the AI agent memory plugin in the Claude plugin marketplace, includes a built-in registry of 79 models. The registry holds 29 embedders, 34 LLMs and 16 rerankers. Given a model identifier, it auto-infers the provider type, the endpoint and the dimensionality (the length of the vectors an embedder produces). According to the plugin's marketplace listing, this inference reduces manual setup.